**From a tunnel hostname to a tool call in the Messages API**

Suppose a team has an active MCP tunnel on Claude Platform (a research preview) and a private Model Context Protocol server reachable at `<subdomain>.<your-tunnel-domain>`. To let Claude call that server's tools from the Messages API, the team passes the server's URL in `mcp_servers`, adds an `mcp_toolset` entry to `tools`, and sets a required beta such as `mcp-client-2025-11-20`. These pieces make up the format of the MCP connector, which is the feature for using tunneled servers from the Messages API. The tunnel does not authenticate to the server, so any OAuth or bearer token is supplied as for any other MCP server.